**Q: I assumed the Files.com connector for Claude was read-only, basically a search box for my files. Is that right?**

No, it is described as doing more than search. According to its Claude marketplace listing, the Files.com MCP connector makes it easy to find, access, upload, organize and share business-critical files directly from your AI workflow. Finding and accessing are two of those five activities; the other three, uploading, organizing and sharing, go beyond reading. The listed tools point the same way, since `Find_File` sits alongside `Copy_File`, `Create_Folder` and `Delete_File`. The ease-of-use wording is the listing's own description of the connector, which links your Files.com site to Claude and works within your account's existing permissions.